**Questions and answers for Claude Code users: the Development Partner Program**

*I was told that my organization enrolled in the Development Partner Program. What is it?*
It is an optional Anthropic program. Eligible organizations choose to share their Claude Code sessions, and Anthropic may use them to improve its services, with model training as one of those uses. You heard about it because Anthropic's program informs all members when their organization enrolls, and the setting applies to all of them.

*What does Anthropic do with the sessions?*
The sharing helps Anthropic make Claude better at coding for every user, ground model improvements in actual developer workflows, and move the field of AI-assisted coding forward.

*How would we stop participating?*
For an account on prepaid billing, an admin authorized to enter into agreements opens Claude Console, goes to Settings > Privacy controls, finds the Development Partner Program section, and clicks "Leave." Data that was shared before then is still kept for up to two years.

*A friend's company pays by invoice and would like to take part. Where do they sign up?*
Organizations on invoice billing have no join option in their settings. They should get in touch with their Anthropic account executive to learn whether they are eligible.

*Would our Claude Code data be used for training if we had never joined?*
By default, Anthropic does not train on data generated through its commercial products, including the Claude API and Claude for Work. The program is a voluntary way for an organization to allow that use of its Claude Code sessions.